**Q: I changed a value in my project's `settings.json`, and Claude Code acts as if I hadn't. The JSON is valid and the key name is right. What else could be beating it?**

Look for the same key in `settings.local.json`. Among these three settings files, Claude Code applies this order, strongest first:

1. `settings.local.json`
2. `settings.json`
3. `~/.claude/settings.json`

So `settings.local.json` overrides `settings.json`, and both of them override your user-level `~/.claude/settings.json`. If the local file sets the key you edited, its value wins and your change appears to be ignored. Update or remove the key there. The `/status` command shows the active settings sources, including whether managed settings are in effect.